`target_id`, `target_lookup_attr` and `oauth_app_id` identify the target of a new OIDC federation rule in the `platform_federation_rule_created` activity from the Claude API's `GET /v1/compliance/activities`. `target_id` is the tagged ID of the service account the rule authenticates as, such as "svac_...", and is absent when `target_type` is "user" or "oauth_app". User rules identify their target by token-claim lookup rather than a fixed ID. `target_lookup_attr`, present only for "user", names the rule attribute whose value resolves that user. `oauth_app_id`, such as "clid_...", names the targeted OAuth app and is present only for "oauth_app".